The Astravue App's Claude marketplace listing makes two statements about access. First, every request runs with the user's own Astravue permissions, so that "Claude sees exactly what you see — nothing more." Second, write actions, meaning those that change the workspace, are explicit and scoped to the work items that the user names.